**Q: I've differentiated science lessons for years and usually reserve sentence frames and word banks for the lowest group. Anthropic's `k12-lesson-differentiation` skill does the same by default, doesn't it?**

It doesn't. By default, the skill's science reference puts CER (claim, evidence, reasoning) sentence supports and a vocabulary glossary in all three student worksheets, explicitly not in the Below worksheet only. These are its UDL (Universal Design for Learning) features.

That is one of four defaults applied silently when the teacher hasn't specified otherwise. The tiers are below / at / above. The scope is the full lesson, covering all phases plus the exit ticket or CER task. OpenSciEd structure is applied only if use of the OpenSciEd curriculum is confirmed, and it is left out otherwise.